**Tools in Claude Managed Agents**

Claude Managed Agents provides a built-in toolset, and Claude uses those tools autonomously within a session. The product supports custom tools too, meaning tools that the developer adds, and it has its own way of adding them. Developers working in Managed Agents should follow that product's approach when they extend an agent beyond the built-in toolset.